Whether users should see the Zoom meeting UI or a fully custom session is the question that settles doubt between Zoom's Meeting SDK and Video SDK. Routing by this user experience (UX) model is the first branch of the decision tree in the General Skill 5-Minute Preflight Runbook, which belongs to the `general` skill of the partner-built Zoom plugin for Claude in the anthropics/knowledge-work-plugins repository.